A procurement specialist at an architecture studio is filing paperwork for the team's new AI desktop app. The provider's name mentions a large cloud company, so she is about to file only that company's terms.

She should check the exact provider first. Claude Desktop on third-party (3P) is a deployment mode that routes model inference through a provider the organization configures. Two of the supported providers carry a cloud brand but send conversations to Anthropic: Claude Platform on AWS and Claude Models on Google Cloud (Anthropic managed). On either one, users' conversations are sent to Anthropic and governed by Anthropic's Commercial Terms of Service, found at https://www.anthropic.com/legal/commercial-terms.

These two are distinct from Amazon Bedrock and Google Cloud's Agent Platform, where Amazon Bedrock and Google Cloud respectively govern data handling. The studio uses Claude Platform on AWS, so she files Anthropic's Commercial Terms of Service.